**When a command sits waiting for input**

Say Claude asks the bash tool (`bash_20250124`, Claude API) to run something that pauses for typed input. Your application is reading output until an end-of-command marker, called the sentinel line, appears, but the shell never reaches the point of printing it. Without intervention the read lasts forever. Recovery has three parts: kill the shell along with every process the command launched, start a fresh session, and tell Claude through an error `tool_result` (one with `"is_error": true`). The safeguard that triggers these steps is a command timeout, applied to every command.